# Design note: tracking retired signing keys and skill versions

**Goal.** An internal inventory lists an organization's signing keys and skill versions and marks the ones no longer in use. Its input is the Claude Compliance API feed at `GET /v1/compliance/activities`.

**Keys have two kinds of ending.** A key can expire through rotation or be removed through deletion, and the inventory stores these as different states.

- Rotation arrives as `platform_signing_key_rotated`, logged when an in-memory signing key is rotated. The activity has no `signing_key_id` field. It uses `old_signing_key_id` for the expired key and `new_signing_key_id` for its newly created replacement. The inventory saves `key_group_identifier`, which links old and new, and assigns `algorithm` to the new key's row.
- Deletion arrives as `platform_signing_key_deleted` and is permanent. The row for `signing_key_id` keeps the deleted key's `key_name`, `algorithm` and `key_backing_type` (`IN_MEMORY` or `CLOUD_KMS`).

**Skill versions use a composite identifier.** A row is keyed by `skill_id` plus `version`. It opens on `platform_skill_version_created`, which corresponds to `POST /v1/skills/{skill_id}/versions`, and closes on `platform_skill_version_deleted`, which corresponds to `DELETE /v1/skills/{skill_id}/versions/{version}`.

This Python sketch applies one parsed activity to the inventory:

```python
def apply(a, keys, skills):
    t = a.get("type")
    if t == "platform_signing_key_rotated":
        keys[a["old_signing_key_id"]] = "expired"
        keys[a["new_signing_key_id"]] = "created"
    elif t == "platform_signing_key_deleted":
        keys[a["signing_key_id"]] = "deleted"
    elif t == "platform_skill_version_created":
        skills[(a["skill_id"], a["version"])] = "created"
    elif t == "platform_skill_version_deleted":
        skills[(a["skill_id"], a["version"])] = "deleted"
```

Later activities overwrite earlier states, so the caller must apply them in chronological order.